The `output-300k-2026-03-24` beta header lets certain Claude models produce up to 300k output tokens on the Message Batches API. The supported models are Claude Opus 5.5, Claude Opus 5, Claude Sonnet 5.5, Claude Sonnet 5, Claude Haiku 5.5, Claude Opus 4.8, Claude Opus 4.7, Claude Opus 4.6, and Claude Sonnet 4.6. Claude Fable 5.2 is not among them, and its max output is 128K tokens on the synchronous Messages API.